Test boards for a new smart thermostat are wired to a server in the manufacturer's lab. A firmware developer wants an agent to build images and run checks against those boards, which only works if its shell commands run on that server. She does not want to write the agent loop herself.

A self-hosted sandbox in Claude Managed Agents splits the work this way. She creates the environment in TypeScript with the `self_hosted` type:

```ts
const env = await client.beta.environments.create({
  name: "my_env",
  config: { type: "self_hosted" },
});
```

The agent loop remains on Anthropic's side. Tool execution moves: `bash`, file operations and code all run in a container she controls, driven by a worker that polls outbound. Two differences come with the move. The `networking` block does not apply, since she controls egress, and resource mounting and memory stores behave differently than in a cloud environment.